On a small mobile team, Dario wrote a script that is supposed to refuse certain commands in Claude Code. The JSON it prints is valid, yet the refusal never takes effect, and the transcript shows no error at all.

His script is a Claude Code hook, a shell command that runs at a specific point in the lifecycle. When a hook prints valid JSON that has no effect and no error appears, there are two causes to check:

* **Extra output before the JSON.** Something else writes to stdout first, usually an unconditional `echo` in the shell profile, so the output no longer starts with `{`.
* **A field at the wrong level.** For example, `permissionDecision` belongs inside `hookSpecificOutput`, not at the top level.

Starting with `claude --debug` separates them. The debug log contains `Hook output does not start with {` for the first cause and `Hook JSON output had unrecognized keys` for the second.